Customers of Aiko's bike shop ask her chatbot about tire repairs, and she wants each answer to show the full how-to article it drew on. Right now her app receives a sentence or two from the Claude API and then looks up the parent article with its own matching code.

The citations feature can hand back the whole article directly. Citations are structured references, and each one carries a `cited_text` field with the passage being cited. If Aiko sends the article as a custom content document, a type where she defines the chunks, and puts the entire body in a single text block of the `content` list, the article becomes one citable chunk. Its `cited_text` is then the full article rather than a sentence from it. In the Anthropic Python SDK, with `article_body` holding the text:

```python
document = {
    "type": "document",
    "source": {"type": "content", "content": [{"type": "text", "text": article_body}]},
    "title": "Fixing a Flat Tire",
    "citations": {"enabled": True},
}
```